Two siblings share a tablet running a piano-practice coach. The app swaps the learner's identifier when the second child picks up the device, and a bug sometimes swaps it in the middle of one child's session. The next turn then fails with a 404.

The coach uses message threads, the Claude API beta (header `message-threads-2026-08-12`) that keeps a conversation on the server. A thread expects the `passthrough` user profile ID to match its create request: the same ID on every request, or no ID on any. A continue request that adds, alters or omits it gets `thread_not_found`.

For an accidental swap, put the original ID back and retry the continue request. Replaying the whole conversation in a new create request is the usual answer to this error, but here it is the worse option, since a replay can lose earlier thinking blocks.